Paged at night, an on-call engineer sees two symptoms in an agent's network filter. On one machine the process is running but serves no requests. On another it has exited, and she needs a short list of causes to check.

The lifecycle of `srt-proxy`, the standalone HTTP proxy in Anthropic's Sandbox Runtime (srt), covers both. The proxy serves its listener only after the hello message from the decider has arrived. The decider is the separate process that allows or refuses each request, so on the first machine she checks whether it has sent its hello.

For the second machine, the proxy exits in these cases: the lifeline ends (the pipe passed with `--lifeline-fd`, which the host program holds), the decider's stream ends, the decider's stream breaks the protocol, or the listener fails.